Before a busy week, a regional sales lead named Hana wants to know where the people and the stakes have shifted. Is a senior leader joining any call? Has the person who argued for her product moved to another employer? Is a rival vendor circling, or is a customer ready to buy more?

These questions match items in the week overview priorities of the weekly-prep-brief skill's briefing guide, part of the partner-built Common Room plugin in Anthropic's knowledge-work-plugins repository. The guide tells Claude to flag prominently at the top of the brief any expansion signals worth raising in the call. It also lists an executive stakeholder or a new champion attending, a champion being the product's internal supporter at the account. A champion who recently changed jobs, or competitive signals in the account, are flagged there as well.